**Cowork monitoring**

Cowork monitoring is how an organization on a Team or Enterprise plan tracks Cowork usage and activity. It exports events through OpenTelemetry (OTel), using the OTel logs/events protocol, to a collector that the organization names in its settings. The exported events give visibility into five areas: user prompts, model responses, API requests, tool usage, and errors. Sessions that run on a user's computer need Claude desktop app version 1.1.4173 or later to be monitored this way.